**Setting up Claude Code Review: how does the GitHub connection step work, and what changes for GitHub Enterprise Server?**

After you turn on the switch under Review in Organization settings > Claude Ship, a Connect GitHub dialog may open. Click Connect, authorize Claude when GitHub asks, and you'll land back on the admin page with the "Add a repository" dialog open. On GitHub Enterprise Server there's one extra action: choose your instance in the Connect GitHub dialog before you click Connect. You may not see the connection step at all. If "Add a repository" is what opens right away, your GitHub account is already connected to Claude and you can continue from there.